The `ant` CLI sign-in and Workload Identity Federation are two authentication methods for the Claude API, each meant for a different place. `ant` is the API's command-line tool, and signing in with it is recommended for local development. Workload Identity Federation takes its place when the code runs in CI or on a server that has an identity provider. The Claude Platform quickstart also lays out a second path beside the CLI sign-in: creating an API key and setting it as an environment variable.